# Worked example: changing the analyst's prompt and model

A developer wants to run the Chat SDK × Claude Managed Agents quickstart (`managed-agents/chat-sdk` in anthropics/claude-quickstarts), a browser research analyst, and then change how the analyst writes its briefs.

**First run.** She sets the project up manually:

```bash
npm install
cp .env.example .env
npm run setup
npm run dev
```

She adds `ANTHROPIC_API_KEY` to `.env`, which she could have skipped had she used `ant auth login`. The `npm run setup` step creates the agent and its environment, and she pastes the printed IDs into `.env` before starting the server. The chat opens at http://localhost:3000, because `PORT` defaults to `3000` and the UI is served from the same port as the server.

**Editing the agent.** Name, model and system prompt, which together make up the agent's entire identity, all live in `setup/agent-config.ts`. She rewrites the system prompt there and publishes it:

```bash
npm run update-agent
```

This command pushes the edited config onto the existing agent as a new version. She does not run `npm run setup` a second time, since doing so would create a duplicate agent.

**Overriding the model.** To try a different model, she can set the optional `QUICKSTART_MODEL` variable in `.env`. It overrides the agent's model and is applied by `npm run setup` and `npm run update-agent`, so she runs `npm run update-agent` again for the change to reach her existing agent.

**What she leaves unchanged.** `HOST` stays at its default of `127.0.0.1`. The value `0.0.0.0` is meant only for after the demo `getUser` function has been replaced.